An IT administrator at a school-supplies distributor splits Claude API spending by Workspace for each department. The department figures never add up to the overall total, and he finds that his script drops every row with no Workspace ID.

Those dropped rows are real costs. In results from the legacy Get Cost Report endpoint, `GET /v1/organizations/cost_report`, `workspace_id` is the ID of the Workspace that a cost is associated with, for example `wrkspc_01AbCdEfGhJkLmNpQrStUvWx`. It is `null` in two cases: when the request doesn't group by workspace, and when the cost belongs to the default workspace.

His request already sends `group_by[]=workspace_id`, so a `null` there means the default workspace. He should keep those rows and label them that way. Without that grouping, every row has `null`, and the field says nothing about ownership. New integrations should use `GET /v1/organizations/analytics/cost`.